A CISO at a manufacturer leaves a board meeting with orders to move faster on AI, knowing that every review her team runs makes security look like the holdup.

Anthropic Deputy CISO Jason Clinton says this is the observation he hears most from other CISOs, and in his guide "Zero risk isn't the job" he argues that governance doesn't have to be a bottleneck. His evidence is that Anthropic's Governance, Risk, and Compliance (GRC) teams run agents of their own. Examples include agents for security-questionnaire responses, and agents that read vendor questionnaire responses and subprocessor-change notifications and flag the ones Anthropic should object to. From running them he draws three lessons: take the risk register first, understand who built the agents and why, and keep human accountability in the workflow.